**Briefing: the TwelveLabs plugin for Claude**

TwelveLabs is a plugin listed in the Claude plugin marketplace, at claude.com/marketplace/plugins/twelvelabs. The plugin shares its name with TwelveLabs, whose platform it uses, and its subject is video.

**What it is.** The marketplace listing describes the plugin as a "TwelveLabs video AI integration." An integration, in this sense, is a link to another party's service, and the service here is TwelveLabs' multimodal AI platform. The word multimodal describes AI that works with more than one kind of data.

**What it does.** According to the listing, the plugin lets users do three things with videos:

1. Index them.
2. Search them.
3. Analyze them.

All three actions are described as using TwelveLabs' platform, in the listing's words: "Index, search, and analyze videos using TwelveLabs' multimodal AI platform."

**Its status.** The listing carries the label "Anthropic verified." Two parties therefore appear on the page in different roles. Anthropic's name is attached to the verification label, while TwelveLabs' name is attached to the plugin and to the multimodal AI platform that it uses for indexing, searching and analyzing videos.